**Q: I'd like to take something structured on what AI can and can't do, not just watch random videos. Does Anthropic offer anything like that, and roughly how big is it?**

Yes. Claude Academy has a course called "AI Capabilities and Limitations". It runs to 13 lessons, and once those are behind you there is a Course Quiz and then a completion badge. The quiz is listed separately after the last lesson, so the count of 13 covers lessons only. The course opens with "Intro to AI Capabilities and Limitations" and its final lesson is "Next Steps", with the quiz and the badge following in that order.